**A pairing conversation about a session client on Claude Platform on AWS**

Two developers are listing the AWS IAM actions (service prefix `aws-external-anthropic`) for a client that talks to an existing Claude Managed Agents session.

**Priya:** The client posts events and then watches the stream. I went looking for an action about events and found nothing.

**Tom:** None exists. Routes nested below a session, a vault or a memory store borrow the parent's actions. A `GET` uses `GetSession`, `GetVault` or `GetMemoryStore`. A `POST` or `DELETE` uses `UpdateSession`, `UpdateVault` or `UpdateMemoryStore`.

**Priya:** So `POST /v1/sessions/{id}/events` is `UpdateSession`. Does that also let me stream?

**Tom:** No. `GET /v1/sessions/{id}/events/stream` is a read, like `GET /v1/sessions/{id}/events`, so each needs `GetSession`. Your client sends and streams, which means granting both actions.

**Priya:** At the end it removes a session resource with `DELETE /v1/sessions/{id}/resources/{id}`. I added `DeleteSession` for that.

**Tom:** Take it out. That route falls under `UpdateSession`, along with `POST /v1/sessions/{id}/resources` and `POST /v1/sessions/{id}/resources/{id}`. Reading `/resources` or `/resources/{id}` is `GetSession` again. Your list is two lines:

```text
aws-external-anthropic:GetSession
aws-external-anthropic:UpdateSession
```

**Priya:** When I look for these calls in CloudTrail, which event type are they?

**Tom:** Data events. Session routes are logged that way, and so are memory store routes and environment routes, environment work included. If the client later touches vaults, vault credentials or webhooks, those calls are recorded as Management events.